Prompt caching holds first place among the levers for reducing Claude API spend, and once enabled it stays on permanently. It belongs to the free wins, the changes that lower cost without lowering output quality, and it precedes the others in that group: input-token hygiene, loop hygiene, output-token hygiene and batch processing. In Anthropic's published runs it was the largest single lever on every model and benchmark measured, cutting agent-loop cost several-fold at high hit rates. Those results are directional and not guarantees.